**Extra files next to an agent's results**

Opening a session's output folder on the host may show more than the files you asked the agent for. The downloaded `skills/` tree lands there, and so do intermediate files. The reason is that a self-hosted Claude Managed Agents (beta) spawn script mounts this folder at the sandbox's `/workspace`, which is also what keeps deliverables available once the sandbox has exited. In the example script, the folder is made with `mkdir -p "/host/outputs/$ANTHROPIC_SESSION_ID"`, and `/host/outputs` can be any directory you pick.